Whose identity does code take on when it uses Workload Identity Federation in a Claude Console organization? It acts as an identity meant for a program instead of a person. The same is true of code that uses a service account key. In both cases the identity is a service account, one of the things that a Claude Console organization holds alongside members, Developer API keys, and workspaces.